The `aia-generation` skill in Anthropic's claude-for-legal repository, used for AI impact assessments, warns Claude not to assume that an internal-only AI system falls outside regulatory scope. Its reason is that "most regimes treat employee data as personal data and employee monitoring as consequential." Because this holds for most regimes and not necessarily all, the skill adds that the specific rule should be verified.